**The AssemblyAI `transcriber` in the Zoom RTMS example**

`transcriber` is the AssemblyAI real-time service, made with `aai.realtime.createService`, in the Zoom plugin's RTMS example from anthropics/knowledge-work-plugins. It receives audio through `sendAudio(buffer)`, called in the `@zoom/rtms` client's `onAudioData` callback. It emits a `"transcript"` event whose argument carries the words in `transcript.text`. The `onLeave` callback shuts it down with `close()`.

```javascript
transcriber.on("transcript", (transcript) => {
  if (transcript.text) {
    console.log(`[AssemblyAI]: ${transcript.text}`);
  }
});
client.onAudioData((buffer, timestamp, metadata) => {
  transcriber.sendAudio(buffer);
});
client.onLeave(() => {
  transcriber.close();
});
```